**Terraform halts because credentials belong to a different Claude organization**

This message appears before the Anthropic Terraform provider has planned or applied anything:

```text
the configured credentials belong to organization 11111111-..., but the
provider is pinned to organization_id = 00000000-...; refusing to plan or
apply. Use credentials for that organization or update organization_id
```

It means the credentials and the provider block disagree about the organization. The check is driven by `organization_id`, mandatory in every block on the Claude API, while cloud platforms rely on other arguments. Both `ant auth status` and the Claude Console's Organization settings page show the ID.